Write retries in Enterprise Frontier Safeguards (EFS) customer-owned storage, a Claude Platform beta, give you limited time to fix a broken bucket. When a write to your bucket fails, Anthropic retries it. Restore the bucket within about 46 hours of the request and keep each workspace on it, or you can lose that data. Retries stop by about 72 hours after the request, and Anthropic then deletes the data. Nobody can recover it, and it doesn't go to Anthropic-managed storage.